**Just joined a company, ran my usual PDF-link script against the Claude API with their key, and got `organization_media_urls_disabled`. What now?**

That code tells you an organization admin has turned off PDFs by URL in the Claude Console. While the setting is off, a request whose `document` block references a PDF by URL fails with this error.

Change how the PDF is delivered. One option is to encode the file and send it as base64 data in the request. The other is to upload it with the Files API and reference it by the resulting `file_id`, which is the better match when the PDF is large or you'll use it repeatedly.